A team building desktop automation on Claude Platform on AWS will find no Claude Mythos models among the supported choices. Eleven models from other families have available status in the Messages API: Claude Haiku 5.5; Claude Sonnet 5, 5.5, and 5.6; Claude Opus 4.8, 5, 5.5, and 5.6; and Claude Fable 5, 5.1, and 5.2. Each of them can take screenshots and direct the mouse and keyboard by way of the computer use tool.